**`POST /anthropic/v1/agents` on Amazon Bedrock**

`POST /anthropic/v1/agents` is the beta endpoint that creates a Claude Managed Agents agent on Amazon Bedrock. It accepts two optional headers, `anthropic-version` and `anthropic-beta`. Three body fields are required: `execution_identity`, `model` and `name`. The fields `description`, `mcp_servers`, `metadata`, `multiagent`, `skills`, `system` and `tools` are optional. A minimal body looks like this:

```json
{
  "execution_identity": {"type": "aws_role", "role_arn": "<role ARN>"},
  "model": "us.anthropic.claude-sonnet-5-5",
  "name": "Support agent"
}
```